Every night, a hotel booking site's servers roll their logs into one `logs.tar.gz`. The on-call engineer wrote a script that unpacks the bundle on his laptop and sends the pieces to a troubleshooting agent one by one.

Claude Managed Agents (beta, header `managed-agents-2026-04-01`) lets him drop the unpacking step. Archives such as `.zip` and `.tar.gz` can be mounted in a session's sandbox, and the agent can extract them using bash. In the Python SDK, with `client`, `agent` and `environment` already created:

```python
file = client.files.upload(file=Path("logs.tar.gz"))

session = client.beta.sessions.create(
    agent=agent.id,
    environment_id=environment.id,
    resources=[
        {
            "type": "file",
            "file_id": file.id,
            "mount_path": "/logs.tar.gz",
        },
    ],
)
```

The bundle lands at `/mnt/session/uploads/logs.tar.gz`. That mounted copy is read-only, so any modified content goes to new paths in the sandbox. The upload shown applies where the Files API is used; Amazon Bedrock sessions get files without it.